**Q: What connector rules apply when Claude for Manufacturing adapts an existing Fusion model?**

The procedure in `adapt-prior-model.md`, which copies a prior model to a new document and changes its parameters there, runs entirely through the adapter surface described in the plugin's `cad-adapter.md`. Every connector behavior listed in that file applies. Scripts use `run(context)`, and `print()` is the only output. Each inspection call carries `readOnly: true`. A call has to stay under about 25 seconds, and the Design workspace must be active. These rules hold for both skills that call the procedure, `design-space-explore` at step 4 and `rfq-to-quote` at step 7, path B.